Every few seconds, a new message arrives in a delivery company's dispatch system, and the developer maintaining it wants each one handled quickly and cheaply. Among Anthropic's Claude models, the class aimed at this pattern is Haiku. In the article "Claude models explained: choosing the best model for your use case," dated July 24, 2026, Anthropic called Haiku its lowest-cost and fastest model class and said Haiku models are designed for high-frequency workloads where latency and cost matter. Latency here means how long the system waits for a response. The same article said higher production volumes may suit lower model classes, particularly if evaluations show the tasks are completed satisfactorily, so the developer would test Haiku on real dispatch messages before committing.